# How to Check a QuickBooks Register with the month-end-prep Skill

These steps follow the QuickBooks reconciliation reference of month-end-prep, a skill in Anthropic's small-business plugin (anthropics/knowledge-work-plugins). They describe what the skill instructs Claude to do with the month's line-item data.

1. **Pull the line items.** Request the Transaction List by Date report, or an equivalent register, for the target month. Both the uncategorized check and the duplicate check run on this detail.

2. **Paginate when volume is high.** According to the reference, a single request to the QuickBooks API yields no more than 1,000 rows. For a business with many transactions, page through the results with the `startPosition` and `maxResults` parameters, asking for 500 rows at a time to stay safely under the limit.

3. **Flag uncategorized rows.** Read `AccountRef.name`, the field holding the general ledger (GL) account category. Mark the transaction as uncategorized when the value is any of these:
   - "Uncategorized Income"
   - "Uncategorized Expense"
   - "Uncategorized Asset"
   - blank or null
   - "Ask My Accountant", which is QuickBooks' built-in "I don't know" category

4. **Group by `TxnID` before looking for duplicates.** A split transaction is one purchase divided among several categories. It shows up as several rows that share a date and vendor while carrying different amounts, and those rows are not duplicates. Rows with the same `TxnID` are splits of a single transaction, so the grouping has to happen first.

5. **Flag duplicates.** Run duplicate detection only after the split rows have been identified by their shared ID.